**`*.<your-tunnel-domain>` and route hostnames**

`*.<your-tunnel-domain>` is the wildcard name that you can put on a server certificate that you issue for the proxy of a Claude Enterprise MCP tunnel, under the "Your own server certificate" option. Take the domain from the tunnel's page in claude.ai. The alternative is to name the hostname of each route, where a route is a named path to one of your servers. On the domain `abc123.tunnel.anthropic.com`, a route called `docs` has the hostname `docs.abc123.tunnel.anthropic.com`.